A developer maintains the inventory software for a chain of garden centers. It is written in an older language, and she finds that Anthropic publishes no official SDK for it. She wants the software to ask Claude for short plant care descriptions and wonders whether she has to add a second service in another language.

She does not. Raw HTTP requests to the Claude API are the choice when a language has no official SDK, or when a developer needs direct HTTP calls. She can try the call with cURL and then reproduce it in her own language:

```bash
curl https://api.anthropic.com/v1/messages \
  -H "Content-Type: application/json" \
  -H "x-api-key: $ANTHROPIC_API_KEY" \
  -H "anthropic-version: 2026-10-21" \
  -d '{"model":"claude-opus-5-6","max_tokens":16000,"messages":[{"role":"user","content":"Describe how to care for lavender."}]}'
```

The reply is JSON, which her program parses like any other web response.